An app that needs to know when a Zoom cloud recording can be downloaded has to wait until processing is finished. The Zoom plugin, a partner-built plugin for Claude in the anthropics/knowledge-work-plugins repository on GitHub, describes in its WebSockets event reference the event that signals this moment: once the cloud recording is processed and available to download, Zoom sends `recording.completed` over the WebSocket connection.